**FAQ for Slack administrators: taking a channel out of Claude Tag**

*Who can remove a channel through the API?*
The Claude Tag API is open to Claude Enterprise organizations only. It is in beta, and its beta header is `experimental-claude-tag-2026-10-21`.

*Is an API removal different from one made in claude.ai?*
No. The API performs the same removal that an organization owner performs in claude.ai.

*Will people lose their Slack messages?*
They won't. Removal acts on data that Claude Tag holds about the channel, including its settings, sessions, and memory. The Slack channel isn't deleted, archived, or altered, and neither is any message in it.

*When is removal the right operation?*
It fits two situations: a channel that used Claude is being retired, or nobody needs the channel's sessions or memory any longer. A removal can't be undone.

*We only want Claude to stop answering there. Should we remove the channel?*
Change the channel's settings to turn Claude off instead. That is the operation for keeping Claude out.

*Can we wipe the settings and keep the history?*
Yes, with a channel reset, which clears the settings while sessions and memory stay.

*Does removal erase everything connected to the channel?*
Not necessarily. Data that can survive includes:

- some restarted or expired sessions, along with their transcripts
- artifacts now owned by a person, and artifacts published before the channel received its current ID
- workspace notes that Claude saved from the channel
- files stored on your self-hosted runners
- memory and other data belonging to a channel shared across an Enterprise Grid